**`screenshot`, `navigate`, `get_page_text`: the content Claude gets**

`screenshot` and `zoom` each give Claude one image block in the beta browser toolset of the Python and TypeScript SDKs. `navigate` produces this line:

```
Navigated to {url} — {title} (HTTP {status})
```

`get_page_text` and the other string members pass along the string your driver returned, or `(empty)` when that string is empty. Action members that return nothing or one line yield a brief confirmation such as `Clicked.`, and a returned line follows it in a separate text block.